`include_inherited=true` makes the workspace list endpoint of Claude Platform's Rate Limits API return groups even when the workspace overrides none of their limits. Under this setting, just two reasons explain a missing group: it doesn't apply to the workspace, or the organization has no limit set for it. A model group applies when the workspace can access at least one of its models. The parameter defaults to `false`.